**`anthropic-version` and `anthropic-beta` on Archive Service Account**

The headers `anthropic-version` and `anthropic-beta` are both accepted by the Claude API's beta Archive Service Account endpoint, and both are optional. The first takes a string, for example:

```
anthropic-version: 2026-10-21
```

The second, `anthropic-beta`, takes an array of AnthropicBeta values. Neither header replaces authentication: the endpoint still requires an OAuth access token with the `org:admin` scope and does not accept Admin API keys.